Fair usage is the reason Zoom APIs cap how many requests they accept. The cap is not one figure: it depends on the category of the endpoint being called and on the type of account. Nor does each app get its own allowance, since every app on the same account draws on shared limits. These points open the REST API rate-limits reference of the Zoom Plugin, a partner-built Claude plugin kept in Anthropic's knowledge-work-plugins repository on GitHub.